**Forms of the elapsed-time clock**

An elapsed-time clock, which shows a model on the Claude API how long a task has run, comes in two forms. The preferred one is a new message, specifically a mid-conversation system message (a system message placed partway through the conversation) where the model accepts one. The fallback is the in-message form, written at the end of the newest user message. With that form, each earlier clock stays exactly as it was sent.